Code can pass its tests and still fail to survive in a real codebase, and existing benchmarks kept giving credit for exactly that kind of code. Cognition, which makes Devin, responded by building its own measure for grading models, one that its SVP of Research, Silas Alberti, describes as an "anti-slop" standard. The benchmark is named Frontier Code.